A team that needs quicker Claude output on Google Cloud should note which of the two offerings it uses. On the Google managed one, named Claude Models on Google Cloud (Google managed), the faster option is limited to Messages API calls to Claude Opus 5.6, Claude Mythos 5.2 or Claude Fable 5.2. That option, fast mode, is listed there for neither Managed Agents nor Claude Opus 5.5, though the Anthropic managed offering lists both.